**Freezing tool text**

Freezing tool text means fixing each tool's definition for the life of a conversation and replaying that same text on every request. It is the recommended handling of same-name tool definition changes on Claude API models with preserved thinking (Claude Haiku 5.5, for example) where the `inline-tools-2026-09-15` beta is not available. The model sees a stale definition, but the `tools` recorded in each thinking block's `signature` still match, so the reasoning stays valid. Where `inline-tools-2026-09-15` is available, send the changed definition by value instead of freezing it.